`always_ask` is the permission policy to set on any Claude Managed Agents (beta) tool that can move money, such as a tool for payments, withdrawals, transfers or payouts. It holds each call so a person can approve it. Do not use `always_allow` or `auto` for such a tool. If it is a custom tool, which your application runs, don't run a call until a person has approved it. The policy is written like this in Python:

```python
"permission_policy": {"type": "always_ask"}
```